**I moved our MCP server from a public cloud address to 192.168.4.20 and kept the same hostname. Agents on self-hosted Claude Managed Agents still save, but the tools vanished. What broke?**

The move to a private address explains it. Out of the box, the self-hosted server connects to an allowed hostname only at a public address. When the name resolves to nothing but private addresses, saving works and the Model Context Protocol (MCP) tools go missing.

Your address falls in `192.168.0.0/16`, one of three ranges (with `10.0.0.0/8` and `172.16.0.0/12`) where the hostname approach applies. Keep the name in `mcp.allowed_hostnames`, add it without a port to `mcp.private_hostnames`, and apply the change. Do this only if you control the name's DNS records, since their owner can aim your server at other private addresses in your network.